**Hiding account details when recording Claude Code**

A person streaming or recording a Claude Code session may not want their email address and organization name on screen. Claude Code offers a demo mode that removes both from the header and from what `/status` prints, and onboarding is skipped in this mode too. Demo mode is enabled by setting the environment variable `IS_DEMO` to `1` before launching `claude`.